**Q: My Claude API telemetry destination came back with `traces.endpoint_url` set to `null`. Does that mean my traces have nowhere to go?**

A `null` there doesn't leave traces without a target. On a telemetry destination in the Claude API (beta), `null` in `traces.endpoint_url` means that no separate traces URL was registered. In that case the API takes the destination's top-level `endpoint_url` and appends `/v1/traces`. A destination registered with `https://gateway.example.com` therefore gets traces at `https://gateway.example.com/v1/traces`.

When `traces.endpoint_url` does hold a value, it is the full URL that the API posts traces to, returned exactly as you registered it, with nothing appended. That setting exists for collectors that take traces on a path other than `/v1/traces`.